Some projects outgrow a single update because they run as several workstreams followed over time, as migrations, launches and research efforts do. For work of that size, Anthropic has a plugin that generates and publishes a living status page. Its name is project-artifact, and it is found under `plugins/project-artifact` in the `claude-plugins-official` repository on GitHub.